**`quality_clause_acceptance: not_stated`**

`quality_clause_acceptance: not_stated` marks a supplier bid that said nothing about the quality clauses, in the supplier-bid contract of Anthropic's claude-for-manufacturing plugin. The `supplier-quote-request` comparison shows such a bid as "not stated" and never as accepted. Any recommendation that relies on it says so. The off-format bid in the contract's worked example carries this value:

```yaml
supplier_name: "Example Metalworks"
quality_clause_acceptance: not_stated
clause_exceptions: []
```